# The Archive Workspace endpoint in the Claude API

Archive Workspace is a method in the beta organization API of the Claude API. It archives one workspace per call, and the request is a POST to this path:

```
POST /v1/organizations/workspaces/{workspace_id}/archive
```

The only path parameter is `workspace_id`, a string that identifies the workspace to be archived. It sits between `workspaces/` and the trailing `/archive` segment. A workspace whose ID is `wrkspc_01AbCdEfGhJkLmNpQrStUvWx` is therefore archived by posting to `/v1/organizations/workspaces/wrkspc_01AbCdEfGhJkLmNpQrStUvWx/archive`.

Two headers are listed for the method, and both are optional. The first, `anthropic-version`, is a string. The second, `anthropic-beta`, is an array of AnthropicBeta values. The method's beta status does not make `anthropic-beta` mandatory.

The call returns a `BetaWorkspace` object, which describes the workspace that was archived. The example object for this endpoint has twelve top-level fields:

- Identifiers: `id`, `compartment_id`, `external_key_id` and `user_profile_id`
- Timestamps: `created_at` and `archived_at`
- Descriptive values: `name`, `display_color`, `tags` and `type`
- Nested objects: `data_residency` and `inference_data_privacy`

In that example, `name` is `"Workspace Name"`, `display_color` is `"#6C5BB9"`, and `tags` is an object with the pairs `"env": "prod"` and `"team": "platform"`. A caller thus supplies a single identifier in the URL and receives a description of the workspace in reply.